**We found a mistake in a Claude Tag Bundle's instructions. Once I push the fix through the API, every active session picks it up right away, correct?**

Not correct. A session that is already running keeps the instructions it started with, whatever you later send in `instructions` to Update Bundle. The update changes the instructions stored on the Bundle, but it doesn't rewrite them inside sessions in progress.

The same goes for clearing the instructions with an empty string: running sessions still hold the original text. To check your fix, don't test in a session that began before the update. The Claude Tag API is in beta and is available only to Claude Enterprise organizations.